**Q: There's a fold-change value in my Claude Science analysis that I don't recognize. How do I find out where it came from?**

Ask Claude. When you want to see how a number or figure in a Claude Science analysis was made, put the question to Claude, for example: "How did you get this fold-change value?" The same goes for a plot whose construction you want to understand. Claude Science, the set of research tools you turn on in Claude, also lets you see the code that produced a result or download the analysis as a Jupyter notebook to explore in your own tools. Tracing a value back like this is worth doing before you cite it, because Claude can make mistakes.